The customer-escalation skill, part of the customer-support plugin in Anthropic's anthropics/knowledge-work-plugins repository, sorts the reasons to escalate a support issue into six categories: Technical, Complexity, Impact, Business, Time and Pattern. Under Technical it lists a confirmed bug that needs a code fix, a needed infrastructure investigation, and data corruption or loss. Under Complexity it lists an issue that is beyond support's ability to diagnose, an issue that requires access support doesn't have, and an issue that involves a custom implementation.